After reading her meeting prep, an independent advisor decides that the agenda and two talking points would be useful for the client to see beforehand. She asks what to do before passing them along.

The `/pre-meeting` skill in Anthropic's Claude for Financial Advisors plugin tells Claude to flag compliance-sensitive content. If the prep document, or any excerpt of it, will be shared with the client, Claude recommends running the client-facing excerpts through the `/compliance` skill first. The recommendation depends on that condition, because the prep document is written for the advisor. The `/pre-meeting` skill doesn't send anything to the client; sharing is the advisor's call, through their normal workflow. She would pick her excerpts, run them through `/compliance`, and then share them herself.